**Tracing how a design decision evolved**

A graduate student, Farah, is studying how one Model Context Protocol (MCP) feature changed between its first draft and its accepted form. She has been piecing the story together from chat messages and saved screenshots.

There is a more direct record. Features like this are proposed in Specification Enhancement Proposals (SEPs), design documents that specify a feature or process and explain its rationale. SEP files live in the `seps/` directory of the modelcontextprotocol/modelcontextprotocol repository on GitHub, and each file's git history is the record of that proposal.

Farah can open `https://github.com/modelcontextprotocol/modelcontextprotocol/tree/main/seps`, find the file for the SEP that she is studying, and read its git history to see how the text changed.